**Phrasebook: saying Managed Agents settings in Terraform HCL**

Developers who know the Claude API's JSON for Claude Managed Agents need a few translations before writing for the beta `anthropics/anthropic` Terraform provider. Request bodies can't simply be pasted in, because the shapes can differ.

**"Use the `auto` permission policy."** The API expresses this as `{"type": "auto"}`. The provider promotes the type value to a key, giving `{ auto = {} }`. As the default for an agent's toolset:

```hcl
default_config = { permission_policy = { auto = {} } }
```

Choosing `auto` has a consequence for your client code: a tool call can pause until the client approves or denies it.

**"Give the agent the toolset."** Entries in the `tools` list of `anthropic_beta_agent` are keyed by type too, so the simplest entry is `{ agent_toolset_20260401 = {} }`. Inside that key go `default_config` and a list named `configs`.

**"Switch off one tool."** Each `configs` entry uses the tool's name as its key:

```hcl
configs = [
  { web_search = { enabled = false } },
]
```

Adding `{ web_fetch = { enabled = false } }` to the list disables `web_fetch` the same way.

**"Run on this model."** The `model` argument takes an object: `model = { id = "claude-opus-5-6" }`.

**"Restrict the network."** This setting lives on the environment resource, `anthropic_beta_environment`:

```hcl
config = { cloud = { networking = { limited = {} } } }
```

Begin with the empty `limited` object. Its options `allowed_hosts`, `allow_package_managers` and `allow_mcp_servers` are added only when the job requires them.

For any setting missing from this list, look up the argument on the resource's Terraform Registry page.